An operations manager at an advisory firm is asked by an advisor whether hooking Claude up to their meeting records could overwrite a contact or wipe a document by mistake. The tool in question is the Jump connector from the Claude marketplace, and according to its listing it cannot. The connector gives Claude read-only access to the user's meeting data, contacts and documents, so nothing is created, changed or deleted. The manager's second worry is reach: would Claude see more than the advisor does? Jump's listing says the data is the same data the user already sees in Jump, and that all access is scoped to the user's authenticated Jump account. The advisor's own signed-in account therefore sets the boundary of what Claude can read.